**I'm drafting a ticket for our claude.ai Owner to connect a tunneled MCP server. What goes in it?**

For a standard connector on a Claude Enterprise MCP tunnel, include the connector URL, the authentication settings to choose, and the OAuth client ID if there is one. Then list the clicks:

1. Go to **Organization settings > Connectors**, click **Add** or **Add connector**, and select the custom connector option. Choose **Web** if a type is requested.
2. Enter the URL, check or enter the name, and choose the authentication settings.
3. Leave **Tunnel OAuth configuration** off and click **Add**.

If the authorization server is inside your network or its source-IP allowlist blocks Anthropic, different steps may apply, so settle that before sending the ticket.